**If I want to audit what the simulation agent actually did in a Clinical Trial Forecast run, is `run_log.txt` the place to look?**

Yes. The simulation brief in Anthropic's Clinical Trial Forecast skill defines `run_log.txt` as the record of what the agent ran, in order, together with the outputs. The file holds two more things. One is the implementation choices, meaning the interpretations the agent picked where the parameter sheet `params.json` was ambiguous; these also go into the report's "Implementation choices" table. The other is the two-seed reproducibility check, which the brief requires the log to include.